**I revoked Mail.Read for Claude's Microsoft 365 connector. That blocks reading email, right?**

Not by itself, because Microsoft Graph permissions overlap. To block Claude's Microsoft 365 connector from reading email on work or school accounts, revoke all of these in the Microsoft Entra Admin Center:

- `Mail.Read`
- `Mail.ReadBasic`
- `Mail.Read.Shared`
- `Mail.ReadWrite`
- `MailboxFolder.Read`
- `MailboxItem.Read`

`Mail.ReadWrite` is on the list because it also allows reading. Removing it has a side effect: Claude can no longer work with drafts or move or label messages. Your tenant's grant may include other permissions beyond those the connector now requests, so check the grant too.